**Q: Support desk on Zoom's Electron SDK: which pieces, and how is the queue handled?**

The closest match is the "support operations dashboard" scenario, described in the Meeting SDK Electron skill of the Zoom plugin in Anthropic's knowledge-work-plugins repository. Agents join support sessions from a desktop app. For the assistance workflows, the app uses three modules: participants, chat and share. Queue handling comes from automating two meeting features, the waiting room and host controls.